**Troubleshooting: failures after enabling the Anthropic git proxy on Claude Code self-hosted runners**

This entry covers self-hosted environments (public beta, Team and Enterprise plans) whose runners use the Anthropic git proxy, the mode in which Anthropic serves git for sessions. First determine whether the runner itself dies or only its sessions do.

**Symptom: the runner exits at startup on every restart.**
The likely cause is capacity. The published Kubernetes and Docker Compose recipes for self-hosted runners use `--capacity 4`, but the proxy requires one session per runner process. Adding `--use-anthropic-git-proxy` or `CLAUDE_RUNNER_USE_GIT_PROXY=1` to a recipe while leaving the capacity alone makes the runner exit each time the orchestrator restarts it. Set `--capacity 1` and add replicas to regain parallelism.

**Symptom: capacity is `1` and the runner still refuses to start.**
Check the git version. The proxy needs Git 2.32 or later, because earlier versions ignore the per-session git configuration that the runner creates. Confirm as well that Claude Code is v2.1.267 or later, the minimum version for the proxy.

**Symptom: the runner is up, but sessions with a repository outside github.com fail to start.**
Anthropic serves a session only if all of its repositories are on github.com. One repository on another host is enough to stop the session, and GitHub Enterprise Server isn't supported yet. Turn the proxy off for that environment's runners and supply git credentials on the runner instead.

**Symptom: one person's sessions don't start while a colleague's do.**
Each person who creates user sessions with a repository needs their own connected GitHub account on a runner with the proxy. Without that connection, the sessions don't start. Ask that person to connect GitHub.